**`claude update`, `claude install` and `claude doctor` outside the allowed range**

`claude update`, `claude install` and `claude doctor` stay usable when Claude Code's version falls outside an organization's limits. Those limits come from two managed settings: `requiredMaximumVersion`, the newest version allowed to start, and `requiredMinimumVersion`, the oldest. Above the ceiling or below the floor, Claude Code exits at startup, yet these three commands keep working so that users can recover. Both settings require Claude Code v2.1.163 or later.